Part of the Enterprise Frontier Safeguards (beta) application concerns cloud accounts and products. From cloud admins, collect the IDs of your other Claude organizations, AWS accounts, Google Cloud projects and Azure subscriptions that use Claude; for Google Cloud, give project numbers. From the product team, find out whether people outside your company use a product you built on Claude and whether they can prompt the model, and get a link to that product along with a short description. You enter all of this in Anthropic's Verification Portal.